**Why a mod's counter restarts after you save its code**

With the example mod `first-mod` running in an interactive session opened by `claude --plugin-dir ./first-mod`, saving a change to `register.js` makes `/tally` start counting tool calls from zero. The transcript also gains a line naming the mod's hooks and saying it reloaded. Claude Code has picked up the new code, run the module's `register` function once more, and reset the variable declared as `let calls = 0`. This behavior is the hot reload of the hooks module, the mod's entry file, in Claude Code v2.1.287 or later.